At a university lab, graduate student Wen must retire a Claude Managed Agents agent that the group runs on Google Cloud (Anthropic managed). He has `gcloud` on his laptop and is hunting for an Anthropic API key to paste into the request.

The Google Cloud (Anthropic managed) example for the beta Archive Agent endpoint takes its bearer token from `gcloud auth application-default print-access-token`, which runs inline in the `Authorization` header. Three more headers accompany it: `Content-Length: 0`, as the POST has no body, `anthropic-version: 2026-10-21` and `anthropic-beta: managed-agents-2026-04-01`.

```bash
curl https://claude.googleapis.com/v1/projects/$ANTHROPIC_GOOGLE_CLOUD_PROJECT/locations/global/workspaces/$ANTHROPIC_GOOGLE_CLOUD_WORKSPACE_ID/invoke/v1/agents/$AGENT_ID/archive \
    -X POST \
    -H 'Content-Length: 0' \
    -H 'anthropic-version: 2026-10-21' \
    -H 'anthropic-beta: managed-agents-2026-04-01' \
    -H "Authorization: Bearer $(gcloud auth application-default print-access-token)"
```

Wen supplies the lab's project, workspace ID and agent ID as shell variables.